A solar installer is retiring its old estimating tools. The cleanup ticket asks a developer to script two things: make the old collection of Claude plugins default to unavailable today, and delete the collection next month, then hook a new Git repository up in its place.

These collections are plugin marketplaces, and the Plugins API for Claude Enterprise organizations covers only part of the ticket. It reads marketplaces with `GET /v1/organizations/plugin_marketplaces` and `GET /v1/organizations/plugin_marketplaces/{marketplace_id}`. It sets an organization marketplace's default installation setting with `POST /v1/organizations/plugin_marketplaces/{marketplace_id}`, where the field `default_installation_preference` can take `not_available`. With an Enterprise Admin API key, the reads use `read:plugins` and the write uses `write:plugins`.

Creating a marketplace, connecting one to a repository and deleting one all happen in claude.ai. Those steps of the ticket go to a person working there.